`CLAUDE_CODE_EVEN_MORE_DANGEROUSLY_SKIP_PERMISSIONS` (Claude Code v2.1.311 or later) turns off the prompt for critical-path `rm` and `rmdir` commands in `bypassPermissions` mode, but a deny or ask permission rule targeting Bash, Edit or Read cancels it. The rule counts if it exists at launch or once Claude Code reads it during the session, even if you remove it later. Remove the rule and restart `claude`. To leave a tool out, use `--tools` instead of a deny rule. Set the variable only in an isolated environment whose contents you can afford to lose.